**A token meant for another client can slip past default settings**

Imagine calling a JWT library with only keys and an algorithm. It will most likely confirm the signature and that the token's `exp` time hasn't passed. In many libraries, though, nothing then asks who issued the token or which app it was meant for. A Sign in with Claude (beta) back end closes that gap by passing two expected values during ID token validation: its client ID for the `aud` claim, and `https://identity.anthropic.com/users` for the `iss` claim.